Registration, opt-out and deletion mechanisms mark a regulation as a data broker/ad-tech regime, and adequacy, mechanism and assessment requirements mark it as a cross-border transfer regime. Breach-notification rules form their own category whether they stand alone or sit inside a broader law. Claude is given these markers for categorizing a new regulation by the reg-gap-analysis skill, which ships in the privacy-legal plugin of Anthropic's claude-for-legal GitHub repository.